MSApps Agents MD Optimizer is a plugin listed in the Claude marketplace. It works on agent-instruction files, meaning CLAUDE.md, AGENTS.md and their variants. The listing describes two jobs. The plugin can audit a file that has become bloated and rewrite it lean, or it can author a new file from scratch following the 200-line "recipe book" principle.